`claude-instant-*` and `claude-2.x` model names often appear in code written for Text Completions, the `client.completions.create()` interface removed in `anthropic` Python SDK 1.x. These models are retired and return a 404 on every SDK version, so upgrading the package does not fix the call. When porting to Messages, keep a model that is still served; otherwise switch to `claude-opus-5-6` so the code runs, then validate the completions-era prompt against the new model.

```python
message = client.messages.create(
    model="claude-opus-5-6",  # was "claude-2.1"
    max_tokens=256,
    messages=[{"role": "user", "content": "Why is the sky blue?"}],
)
```